**Briefing: Questions About MeisterTask and AI Assistants**

*What is MeisterTask?*
Its Claude marketplace listing calls it a work management platform that is "Hosted in Germany and built on simplicity." The listing says that projects, tasks, and documentation all come together there in one place.

*Can an assistant set up a new project?*
According to the listing, it can do so after the MeisterTask MCP server, which links the assistant to a MeisterTask workspace, has been authorized. Given a brief or a goal, the assistant plans and structures the project, creating its sections and tasks.

*Can it find existing work?*
The listing says that an authorized assistant searches tasks, projects, and notes alike, and pulls the context it finds into whatever conversation is under way.

*Does it help with recurring check-ins?*
Daily standups and weekly reviews are both named in the listing. The authorized assistant runs them by producing a summary, across projects, of overdue work, work that is due, and work that was recently completed.

*Which tools cover checklists and labels?*
The server's listed tools are prefixed with `mt_`. Five concern checklists: `mt_checklists_create`, `mt_checklists_list`, `mt_checklist_items_create`, `mt_checklist_items_update`, and `mt_checklist_items_delete`. Four concern labels: `mt_labels_create`, `mt_labels_list`, `mt_labels_update`, and `mt_labels_delete`. The list also contains a tool named `mt_batch_execute`.